A developer adding a setting to the Anthropic Ruby SDK thinks of a name that feels more natural in Ruby than the one used in other languages. Before choosing it, he should look at what the other SDKs do. The anthropic-sdk-ruby CLAUDE.md makes matching them the default for anything cross-SDK.

That covers environment variable and option names, header semantics, credential precedence, the non-streaming `max_tokens`/timeout guard, telemetry values and helper shapes. One helper shape given as an example is the accumulated stream returning the non-streaming `Message`.

Matching is a default, and a departure remains possible. If he decides deliberately to diverge from the other SDKs, CLAUDE.md asks him to mention that divergence in the pull request.